**Beta headers in Claude Managed Agents: memory, orchestration, Outcomes and Dreams**

Claude Managed Agents is Anthropic's fully managed harness for running Claude as an autonomous agent. A beta header is a value that you include in a request to use a feature that is still in beta or preview. Knowing which value a feature needs matters here, because one of the features below uses a different header from the rest.

Three features arrived under the standard header, `managed-agents-2026-04-01`. Memory entered beta on April 23, 2026. Multiagent orchestration and Outcomes followed on May 6, 2026, also in beta. An integration that already sent the standard header had the right value for all three.

Dreams are the exception. A dream takes an existing memory store and transcripts of past sessions as its input, and writes a reorganized output memory store. In that output, duplicate entries are merged, stale entries are replaced, and new insights are surfaced. Dreams became available on May 6, 2026 as a research preview. Their endpoints are gated by a header of their own, `dreaming-2026-04-21`, and you request access at https://claude.com/form/claude-managed-agents to try them.

| Feature | Status at launch | Header |
|---|---|---|
| Memory | Beta | `managed-agents-2026-04-01` |
| Multiagent orchestration | Beta | `managed-agents-2026-04-01` |
| Outcomes | Beta | `managed-agents-2026-04-01` |
| Dreams | Research preview | `dreaming-2026-04-21` |

Some additions from May 6, 2026 concern how you observe agents. Webhooks are supported, and their event types include lifecycle events for sessions and for vaults. You can also narrow a set of sessions by status, and narrow events by type or by the time they were created.